**The `"closed"` call state in the Managed Agents Python tool loop**

`"closed"` is the value that the Python reference loop for custom tools in Claude Managed Agents (beta; Python 3.11 or later, `anthropic` 2.19.0 or later) stores once a tool call has its result. The loop never prompts for a closed call and never runs it again. Three result events set it: the first below ends an `agent.custom_tool_use`, the second an `agent.tool_use`, and the third an `agent.mcp_tool_use`.

```python
match event.type:
    case "user.custom_tool_result":
        states[event.custom_tool_use_id] = "closed"
    case "agent.tool_result":
        states[event.tool_use_id] = "closed"
    case "agent.mcp_tool_result":
        states[event.mcp_tool_use_id] = "closed"
```